**An empty recap copied forward wipes a fitness plan**

After weeks of training logs, a running-coach app greets its user as a stranger. The app had copied the latest summary block into a new conversation without looking inside it:

```json
{
  "role": "assistant",
  "content": [{ "type": "compaction", "content": null }]
}
```

On Claude API message threads (beta `message-threads-2026-08-12`), threshold compaction (beta `compact-2026-01-12`) can stop at the trigger without writing a summary, which leaves the `compaction` block's `content` as `null`. The API ignores a block like that in a create request and returns no error, so the new thread contains none of the conversation. A request carrying the `compact-2026-09-04` beta header gets a 400 error instead.

The app should read `content` before every create request. On `null`, it can resend the same request, write its own summary (not while an async call is running), or send the full conversation without `thread`.